`/claude-api hillclimb`, Claude Code's iterative search over cost and performance, was run by Anthropic on a customer support benchmark starting from Opus 4.8 at its default (high) effort. It first tried Opus 5 at low effort with prompt-audit applied, reaching 98.9% train accuracy at 2.6 cents per ticket. Sonnet 5 at low effort came next, at 1 cent per ticket but 88.9% accuracy. Adding routing rules and a refund-cap cross-reference to the prompt brought Sonnet 5 back to 98.9% at the same cost. On 14 held-out tickets, the final configuration scored 90.5% against 78.6% for the original setup, at about one fifth the cost.